A risk officer at a fund asks what happens if things go well, go as expected or go badly, and how likely the extremes are.

Anthropic's initiating-coverage skill (equity-research plugin, financial-services repository) addresses this with Scenario Analysis, which Task 5 (Report Assembly) marks as critical new writing of 1,500-2,000 words. Claude is told to extract data from the financial model's Scenarios tab and write four parts:

- Bull Case, 500-700 words: specific parameters, catalysts, probability, valuation.
- Base Case, 300-500 words: the most likely scenario with rationale.
- Bear Case, 500-700 words: downside triggers, parameters, probability, valuation.
- Scenario Comparison, 200-300 words.

The section also carries the chart `task4_charts/chart_14_scenario_comparison.png` and a Word table from the Scenarios tab, with Bull/Base/Bear columns and key metrics as rows.